`limits.mcp_call_timeout` is the time limit for a single MCP tool call on a self-hosted Claude Managed Agents server. When one call has run for that long, the server gives it up. The default is `4m`, and the environment variable is `CMA_LIMITS__MCP_CALL_TIMEOUT`. Model calls are timed by a different setting, `limits.model_call_timeout`.